**Removing records of refused sign-in attempts**

Deleting a record of a refused sign-in in Claude for Government does not block the person it names. They can try again, and another refusal produces a new entry. A tenant administrator who wants to tidy the Rejected sign-ins list on the Identity and access page has two options: removing one person's record with **Clear**, or emptying the whole list with **Clear all**.